**An unchanged prompt that still loses its history cache**

Tools, system prompt and messages can be identical across two Claude API requests and the cached message history can still be discarded, if the reasoning configuration differs between them. On some models the loss extends to cached tools and system as well, namely those that render the thinking configuration before both. The remedy is to choose one setting per route and keep it. The parameters involved are `thinking` and the top-level `effort`.